The Messages API gives developers access to Claude's frontier models so that they can build with full control and customization, as Anthropic puts it. Among its capabilities on the Claude Platform are code execution, structured outputs and tool use. Code execution runs Python code, creates visualizations and analyzes data in API calls. Structured outputs make Claude's responses conform to a developer's JSON schema. Tool use lets Claude interact with hundreds of external tools and APIs.